An in-house lawyer has an agreement waiting for signature and first needs to know whether it leaves holes in the company's insurance coverage. In the past, finding out meant days of emails and phone calls. Newfront, an insurance platform, built a Claude-powered contract review tool for this situation. The tool gives CFOs and legal teams insights about coverage gaps along with suggested adjustments. According to Anthropic's Newfront case study, it replaces days of back-and-forth emails: contract reviews are now completed in minutes instead of days, and legal teams have eliminated the need for time-consuming calls and email chains. The case study lists endless cycles of contract review among the manual processes that legal departments have long faced.